A user profile on the Claude API, created with `POST /v1/user_profiles`, represents an end customer so that requests can be attributed to it. Despite the word "user", a customer that is a company gets exactly one profile. Individual people at that company don't each get their own; requests made for the company all carry the same `uprof_` ID.